**What to save before claude.ai/design closes**

Chats with Claude and project comments are the items Anthropic told users to save on October 8, 2026, because they remain on the standalone site and become unavailable once it shuts. Public links to projects hosted there will also break at closure. The projects themselves required nothing from users at the time of the announcement and continue to function until then. All of this concerns the standalone version of Claude Design, available through December 14.